**How to decommission an MCP Tunnel**

MCP Tunnels (private beta) connects Claude to MCP servers in a private network through two components you deploy, cloudflared and the MCP Gateway. When a tunnel is no longer needed, remove it in four steps, in this order.

**1. Get the tunnel ID.** The ID lives with the stored credentials that you delete in the last step, so read it first.

```shell
# Helm
TUNNEL_ID=$(kubectl get secret mcp-tunnel -n mcp-tunnel \
  -o jsonpath='{.data.tunnel-id}' | base64 -d)

# Docker Compose
TUNNEL_ID=$(sudo cat tunnel-data/tunnel-id)
```

**2. Stop the deployment.** On Kubernetes, run `helm uninstall mcp-tunnel -n mcp-tunnel`. With Docker Compose, run `docker compose down`. The Helm credentials Secret remains after the uninstall, because the setup Job created it and Helm did not.

**3. Archive the tunnel.** Generate a fresh API token for this call to the Tunnels API, and revoke the token when you have finished. Like every Tunnels API request, this one needs three headers: a bearer `Authorization` header, `anthropic-version: 2023-06-01`, and `anthropic-beta: mcp-tunnels-2026-02-24`.

```shell
read -rs API_TOKEN && export API_TOKEN

curl -X POST "https://api.anthropic.com/v1/tunnels/${TUNNEL_ID}/archive" \
  -H "Authorization: Bearer $API_TOKEN" \
  -H "anthropic-version: 2023-06-01" \
  -H "anthropic-beta: mcp-tunnels-2026-02-24"
```

**4. Remove the stored credentials.** Stopping the deployment leaves them in place, so delete them yourself.

```shell
# Helm
kubectl delete secret mcp-tunnel -n mcp-tunnel

# Docker Compose
sudo rm -rf tunnel-data
```

For help with any step, contact your Anthropic account team.